**Worked example: a Claude user in Perth with a response to report**

Mira lives in Perth and uses Claude. One day she receives a response that she considers harmful, and she has three questions.

*How does she tell Anthropic?* She clicks the "thumbs down" button on the response. Claude's reporting tool is reached through that button, so the reporting process is now under way.

*Can she take it to someone outside Anthropic?* Yes. Mira can also refer the matter to the eSafety Commissioner, the independent body that regulates online safety for the Australian Government. She opens the Claude Help Center, finds "Report a Concern: Australian DIS Standard compliance", and follows the link to the referral instructions. The Commissioner runs complaints reporting schemes, and through them it applies its legal powers to protect Australians. Those powers extend across most online services and platforms. Looking into complaints is part of its work, together with helping to stop and remove online risks and to limit their impact.

*Where can she learn more about staying safe online?* Mira volunteers with a neighbourhood group and would like something to share with its members. The eSafety Commissioner produces information and advice at no cost. The material is evidence based, designed to be easy to use, and intended for both general and diverse audiences. The Commissioner also uses training and education to empower individuals and communities. Mira visits the Commissioner's website for further information.